Whether zero data retention (ZDR) applies without restriction to a Claude agent that saves notes between sessions depends in part on the model in use. The note-keeping feature is ZDR eligible, but Covered Models are subject to restrictions, so a developer relying on that eligibility checks whether the chosen model is a Covered Model. On Claude Platform, the feature with this status is the memory tool, in which Claude requests file operations under `/memories` and the application runs them.